Someone who wants to look for private-market opportunities, screen them and then analyse them without leaving Claude can turn to a connector built for those three jobs. The Claude marketplace lists it under the name Grasp. Finding, screening and analysing are the tasks that its listing puts first, and the page offers an "Add to Claude" link for connecting it.